A startup's operations lead administers the company's Claude Team account. The developers have asked her to turn on automated bug review for their projects on GitHub, and she needs to know what to do and whether they could do it without her.

The product they want is Anthropic's Code Review, which has left research preview and is available to Claude Team and Enterprise organizations. Anthropic describes setup as an admin's job, with three steps:

1. Enable Code Review in Claude Code settings.
2. Install the GitHub App.
3. Select the repositories.

In the last step she picks which of the developers' projects are covered. An admin can also choose a review level for each repository from Quick, Standard, and Deep, with Standard as the default.